Marcus is a cloud architect at a grocery chain that has standardized on Microsoft's cloud tools. A sister company in the same group builds on Amazon's. Both want to try an AI agent for their online stores, and Marcus has been asked whether one reference design could serve the two companies without either changing provider.

Anthropic's commerce agents blueprint runs on four platforms: the Claude API, Amazon Bedrock, Google Cloud, and Microsoft Foundry. The blueprint, announced on Sep 2, 2026, is a working reference for a shopping agent that acts for the customer and a merchant agent that acts for the store. For Marcus, Microsoft Foundry is the matching option, and the sister company can use Amazon Bedrock. A team on Google Cloud, or one that calls the Claude API directly, is covered by the same blueprint.